**How to install the 10x Genomics extension as an individual Claude user**

The 10x Genomics integration lets you run single cell genomics workflows by talking with Claude. It is delivered as a desktop extension, and it relies on Claude's use of local connectors through such an extension, so the installation takes place inside the Claude Desktop App.

Have your 10x Cloud Analysis account ready, because the last step asks you to authenticate with it.

1. Download the Claude Desktop App.
2. In the app, go to Settings > Extensions.
3. Click "Browse extensions".
4. Click "10x Genomics".
5. Click "Install".
6. Follow the instructions to authenticate with your 10x Cloud Analysis account.

Members of a Team or Enterprise organization follow these same steps. If the organization restricts which desktop extensions its users can access, an Organization Owner has to make the 10x Genomics extension available first.

After installation, a first request can come from the integration's common use cases. You can set up a Cell Ranger count analysis, or a Cell Ranger multi analysis with multiplexing. You can also batch process multiple samples, monitor and download analysis results, or ask Claude to help interpret QC metrics and results.

For help with wording your requests, the 10x Genomics MCP Server Documentation has sample prompts and prompting best practices. It also gives more details on accessing the integration.